**Q: I'm nervous about missing a spot. If I forget to update one file and pass an old `httpx.Client` as `http_client=` on Anthropic Python SDK v1, will it quietly misbehave in production?**

That mistake cannot fail silently. In v1, passing an `httpx.Client` or `httpx.AsyncClient` from the old `httpx` package as `http_client=` raises a `TypeError` at construction time, when the SDK client is created. The SDK now runs on `httpx2`, an API-compatible fork of `httpx`, so the HTTP client has to come from that package. To fix the error, change the import in that file to `import httpx2 as httpx`, or use the SDK's `DefaultHttpxClient` or `DefaultAsyncHttpxClient`, which already point at `httpx2`.